Submission to the Institutional Review Board (IRB) for approval comes last in the sequence that Anthropic's clinical-trial-protocol skill suggests once its operations and statistics content is drafted. First the user concatenates all sections in Step 5, then reviews the complete protocol, then has a biostatistician validate the sample size calculation. An FDA submission for a Pre-Submission meeting follows, if applicable, ahead of the IRB. This ordering is the next-steps list in the example summary for Step 4 of the skill, part of the healthcare plugin in anthropics/healthcare.